**How to tune Claude Fable 5 for quick back-and-forth in an editor chat**

An assistant that sits beside a developer's editor gets many short messages, and some of them are questions instead of orders. These steps fit Claude Fable 5 to that use.

**Step 1: Start from the default effort.** Effort is the primary control over the trade-off among intelligence, latency and cost on Claude Fable 5. Most tasks start at `high`. Reserve `xhigh` for the workloads most sensitive to capability, and use `medium` or `low` for routine work.

**Step 2: Lower it for pace.** Wanting a quicker, more interactive style is one reason to reduce effort. A task that completes but takes longer than it should is another. Claude Fable 5 still performs well at lower settings, where it often surpasses prior models set to `xhigh`.

**Step 3: Separate questions from change requests.** A developer who types "I wonder why this cache misses so often" is thinking out loud. Add this to the prompt so that the reply is an assessment and the files stay untouched:

```text
When the user is describing a problem, asking a question, or thinking out loud rather than requesting a change, the deliverable is your assessment. Report your findings and stop. Don't apply a fix until they ask for one.
```

**Step 4: Put the answer first.** Tell the model what its opening sentence must do:

```text
Lead with the outcome. Your first sentence after finishing should answer "what happened" or "what did you find": the thing the user would ask for if they said "just give me the TLDR." Supporting detail and reasoning come after.
```

For the cache question, the intended reply names the finding in sentence one, gives the reasoning afterward, and leaves the fix until the developer requests it.